**Q: Our company isn't unionized. Does the employee-representation part of the international-expansion briefing still matter for us?**

It still applies. In the international-expansion skill of Anthropic's employment-legal plugin, item 6 of the briefing request asks outside counsel directly whether any sectoral collective agreement covers the company even if it is not unionized. The same item asks whether the country has works council, employee representation, union or collective bargaining requirements, and at what headcount they trigger. It also asks what consultation or co-determination rights apply. The skill does not supply these answers itself, and it leaves them to local counsel.